**Q: On 0.x I kept seeing a `DeprecationWarning` for `beta.messages.parse(..., output_format=Order)`, so I figured passing a class was on its way out. Should I rewrite those calls before upgrading to v1 of the Python SDK?**

Leave them as they are. In v1 of the Anthropic Python SDK, `beta.messages.parse()`, `beta.messages.stream()` and `beta.messages.tool_runner()` no longer emit that `DeprecationWarning` when you pass a class as `output_format=`. The class form is now the only form those three helpers take for that argument, so this call is correct on v1:

```python
client.beta.messages.parse(..., output_format=Order)
```

The calls to rewrite are the ones passing a raw schema dict. `beta.messages.stream()` accepted one in `output_format=` on 0.x, and v1 raises a `TypeError` for it. Schema dicts go in `output_config={"format": {...}}`.